For both the reply text and the tool input to flow incrementally, a TypeScript app on the Claude API makes one change on the runner and one on the tool. The beta tool runner is created with `stream: true`, and the tool is given `eager_input_streaming: true`. Leaving out the tool flag means `input_json_delta` arrives in one burst at the end. The option form below needs `@anthropic-ai/sdk` 0.136.0 or later; earlier releases spread the flag onto the returned tool.

```typescript
const getWeather = betaZodTool({
  name: "get_weather",
  description: "Get current weather for a location",
  inputSchema: z.object({ location: z.string() }),
  run: async ({ location }) => `72°F and sunny in ${location}`,
  eager_input_streaming: true,
});

const runner = client.beta.messages.toolRunner({
  model: "claude-opus-5-6",
  max_tokens: 64000,
  tools: [getWeather],
  messages: [{ role: "user", content: "What's the weather in London?" }],
  stream: true,
});
```